`num_chunks_to_recall = 150` sets the candidate pool in `retrieve_advanced`, the Python hybrid search function of the Claude Cookbook guide "Enhancing RAG with contextual retrieval" (September 13, 2024). The value is passed as `k` to both retrievers, semantic search and Elasticsearch BM25 keyword search. Each result is reduced to a `(doc_id, original_index)` tuple, and the two tuple lists are merged through a set so that duplicates disappear before scoring.

```python
num_chunks_to_recall = 150
semantic_results = db.search(query, k=num_chunks_to_recall)
bm25_results = es_bm25.search(query, k=num_chunks_to_recall)
```